# Six reasons in two families: a study summary

When cache diagnostics on the Claude API attaches a `cache_miss_reason` to a response, the object is a discriminated union: its `type` field decides what the object means. Six types exist, and they fall into two families.

| Family | Types | What you learn |
| --- | --- | --- |
| Divergence located | `model_changed`, `system_changed`, `tools_changed`, `messages_changed` | Where the request first differs from the previous one |
| No comparison produced | `previous_message_not_found`, `unavailable` | No divergence point is given |

**Reading the first family.** A response names only the earliest divergence. It is not a full list of differences, so fix what is reported and then test again, because later differences might have been concealed.

**Reading `previous_message_not_found`.** The API stores a fingerprint (hashes and token-count estimates) for each request that includes the `diagnostics` object. This type says that no fingerprint exists for the `previous_message_id` you supplied. It is not evidence that your request changed. The usual causes are an earlier request sent without `diagnostics`, one sent from another workspace, or too long a gap between the two. Send the object on every turn and keep turns close in time.

**Reading `unavailable`.** Your request went through normally, but diagnostic information could not be given. One case is a change in another prompt-affecting parameter while `model`, `system` and `tools` match: `tool_choice`, `thinking`, `context_management`, `output_config`, `output_format`, or the active `anthropic-beta` headers. Another is a very long conversation whose divergence is past the comparison horizon. Hold those parameters constant throughout a cached conversation, and turn to the manual prompt caching troubleshooting checks if the result keeps returning.